Kenji is preparing a workshop in Japan and wants a cheap, nearby home for the Agent Battle event server from anthropics/cwc-workshops, with an address that stays put.

The event server's README recommends Fly.io, its hosting option A. The reasons it gives are a stable URL, a cost of about $5 a month, deployment in minutes, a restart button in the dashboard and an available Tokyo region. From the `agent-battle/event` directory he runs:

```bash
fly launch --copy-config --no-deploy        # pick an app name; uses fly.toml
fly volumes create event_data --size 1 --region nrt
fly secrets set \
  WORKSHOP_KEY=$(openssl rand -hex 16) \
  ADMIN_KEY=$(openssl rand -hex 16) \
  MC_SEED=611578087908456433 \
  EVENT_NAME="Agent Battle — Tokyo" \
  PUBLIC_URL=https://<app-name>.fly.dev
fly deploy
```

The first command picks the app name without deploying, the second creates the volume, and the third sets the environment variables, generating both keys with `openssl rand -hex 16`. He saves both generated keys.